# Connect timeouts and read timeouts mean opposite things in a Linked billing refresh

Linked billing is part of Claude Platform OAuth, a Beta Service whose behavior can change. An app that holds a customer's OAuth tokens renews them by sending the refresh token to `auth.claude.com`, which replaces that token. Many HTTP clients treat all timeouts alike, but here the kind of timeout decides what the app may do next.

A connect timeout, like any failure to reach `auth.claude.com`, means that the token never left. It is unused, and the app can send it again later.

A read timeout means that the request went out and no answer came in time. The refresh might still be running, so the token must not be sent again. The app stops refreshing that customer and links them again.

Between the two lies a network drop after the request went out, or a `5xx` other than a marked `503` refusal (one with a `retry-after` header and a top-level `"type": "error"`). The refresh might have worked, and exactly one immediate resend is allowed. It has to arrive within 30 seconds of the replacement, a moment that the app can't observe, so the app counts from its first send and leaves travel time. New tokens from that resend are stored and used exclusively. After any other outcome, or if the resend can't go out in time, the token isn't sent again.

Lateness is costly: a replaced token that arrives after 30 seconds gets `invalid_grant`, every token is revoked, the customer shows as **Unlinked**, and nothing can bill them until they link again.

Anthropic's Python refresh sample encodes the limits:

```python
REQUEST_TIMEOUT = httpx2.Timeout(10, connect=2)
SECOND_REQUEST_DEADLINE_SECONDS = 4
```

It allows 2 seconds to connect and 10 for an answer. Because the 4-second resend deadline is shorter than the read timeout, a request that timed out is never repeated.